**Finding the newest EFS eligibility list ID**

Before onboarding an end customer to Enterprise Frontier Safeguards (EFS) on Amazon Bedrock, a platform needs an ID beginning with `elst_`, which identifies Anthropic's latest eligibility list. Bedrock platforms follow the check used on Claude Platform. Passing the policy `efs_edc_20261119` and `limit=1` returns the ID with the file's size in bytes and SHA-256 value. In the Anthropic Python SDK, the call is the `list` method of `eligibility_lists`, under the beta namespace:

```python
client = anthropic.Anthropic()

page = client.beta.user_profiles.eligibility_lists.list(policy="efs_edc_20261119", limit=1)

for entry in page.data:
    print(entry.id)
    print(entry.file.size_bytes)
    print(entry.file.sha256)
```